**"Put the certificates back": the four cases**

"Put the certificates back" is a step in rebuilding `data/` without a current backup on a Docker Compose MCP tunnel in Claude Enterprise. Pick the case that fits:

* Your own certificate authority (CA), first host: copy the CA with the certificate setup's command.
* Your own server certificate, any host: use the certificate setup's copy command.
* A CA that setup created, first host: run setup with a new token.
* An added host, unless it uses your own server certificate: copy the certificate from the first host instead.